**Q: Adding a second model sounds like it must cost more than using the big model for everything. Is the Claude Code advisor ever cheaper, and how do I check?**

It is typically cheaper than running the stronger model throughout. The advisor is a second model that Claude consults at decision points, not on every turn. With a pairing such as a Sonnet main model and an Opus advisor, Sonnet handles routine work and Opus tokens are spent only on consultations. To see what you've used, run `/usage`, whose session totals include advisor usage.

The saving is typical and not guaranteed, and it comes from a deprecated feature that turns off in January 2027. Claude Code has been optimized to run without the advisor, so Anthropic recommends a single strong model chosen with `/model`.